Native permissions, compliance rules, and audit logging are the controls that apply when AI agents work with Egnyte content through the integration in the Claude marketplace, according to that listing. The component said to enforce them is the Egnyte MCP server, which the listing says is built by wrapping the public APIs that Egnyte offers.